"Company brain" is the third use case in the Claude Tag guide for startups (November 13, 2026). Claude, tagged in Slack, answers questions with the source of the answer and tags the owner when it isn't confident. It can also keep knowledge current by recording a thread's decision in the team's docs the same day and by flagging docs that have gone stale. The guide says Claude Tag has taken on this role for many of the startups it interviewed.